Pratham evaluated its Anytime Testing Machine, a practice assessment system that uses Claude, with an LLM-as-a-judge framework, meaning that a large language model performs the evaluation. Sravana Chandra, AI Lead at the education nonprofit, described the method: "We implemented an LLM-as-a-judge framework, benchmarking model evaluations against internally developed golden datasets that were manually validated by subject matter experts."